The first step of `/revise-claude-md`, a command in Anthropic's claude-md-management plugin that updates CLAUDE.md with session learnings, is called Reflect. It poses one question: "What context was missing that would have helped Claude work more effectively?" Five areas are listed for review: Bash commands that were used or discovered, code style patterns followed, testing approaches that worked, environment or configuration quirks, and warnings or gotchas encountered during the Claude Code session.